**Office and Safari are configured, but the add-in still can't be inspected**

On a Mac running Sonoma or later, an admin can enable Office developer extras and Safari's Develop menu and still see *"No Inspectable Applications"* instead of the Claude Office add-in. A third permission lives in System Settings rather than in Office or Safari: under Privacy & Security, the Developer Tools page needs **Terminal** switched on. The debug command in Anthropic's `claude-for-msft-365-install` plugin calls this the macOS Developer Tools allowlist and counts it as gate 3 of its three setup steps.